Organization webhooks, a beta feature, aren't turned off by customer-managed encryption keys (CMEK); they stay available on the Claude API. What changes is that endpoints can depend on the key of the organization's Default Workspace. For as long as Anthropic can't use that key, the organization webhook endpoints that depend on it lose their events.